# What mods can see when an organization manages Claude Code

Organizations configure Claude Code through managed settings, and those settings can install mods, extensions that act through hooks and through methods on the `$` object. Claude Code 2.1.299 (October 14, 2026) widened what mods could observe and gave gateway operators a new switch.

Two additions were for mods installed by managed settings. With `$.prompt.media`, such a mod's `prompt.submit` hook could read the bytes of an image or a document attached to the prompt. With `$.session.identity()`, the mod could learn how the session was signed in. The call also reported the organization and email, on the condition that managed `forceLoginOrgUUID` listed that organization.

Three mod hooks changed in the same release. `turn.start` was extended from the main loop to subagents' and teammates' turns, with `e.agentId` present on those and missing on the main loop. `skill.prompt` was handed four more items: frontmatter, source, plugin name and file path of the skill. `session.append` received a `queue` door that let a mod write queue records in the transcript that differ from the prompt as sent.

Plugin hooks that guard an action were made to fail closed. If Claude Code could not hand a blockable action to the hook, or the hook could not return its answer, the action was refused. A tool that had already executed had its result withheld.

For sessions behind a Claude apps gateway, the release added a field to the attribution block. Setting `CLAUDE_CODE_ATTRIBUTION_HEADER=0` removes the block. For the Code tab of Claude Desktop, that setting goes in the `env` of the gateway's `code` policy.